**Our customers rarely type a product name. They say things like "I'm redoing my spare room and don't want to overspend." Can the Claude for commerce shopping agent work with that, or is it only a search box with a chat window?**

That request fits it well. The shopping agent in Claude for commerce, an open-source blueprint you fork and adapt, can plan a coordinated set of items toward a goal and fit the plan to a budget. A room is one such goal, as are a trip and an event.

For single purchases, the agent searches your catalog, compares the finalists, and converts a need described in the customer's words into a shortlist with a recommendation. When the customer has chosen, it fills the cart and hands off to your checkout.